Turning off a VPN, disabling active browser extensions, and clearing the browser's cache and cookies are the first things to try when a Claude account sign-in fails with a nonspecific message. Should the failure continue, the next move is looking at Claude's status page for an active incident. This sequence is the troubleshooting path for generic Claude login errors, such as "There was an error logging you in."